The API settings page in claude.ai (`claude.ai/admin-settings/api-access`, listed as **API** under **Organization settings**) is where a disabled Compliance Access Key for the Claude Compliance API is re-enabled. Console Admin API keys are handled elsewhere, on the Admin keys page of the Claude Console at `platform.claude.com/keys/admin-keys`. A third page, `admin.claude.com/api-keys`, applies when the parent organization is enrolled in Centralized Management: there, a parent organization owner re-enables a key that works across all organizations. None of these pages can restore a deleted key.